**A token is in the environment, yet auto-update can't authenticate**

Suppose a Claude Code user exports a git provider token and expects a private plugin marketplace to refresh in the background. The token alone isn't enough. Background auto-update authenticates through the user's configured git credential helpers, so the token matters only when a helper picks it up and supplies it. On GitHub, the credential helper of the `gh` CLI does this, and the variables that it reads are `GH_TOKEN` and `GITHUB_TOKEN`.